Before writing test questions against a realistic-looking rulebook, a developer needs to know which topics the document actually covers, so that each question has an answer inside it.

His file is the Acme Insurance manual at `cost_optimization/assets/policy_manual.md` in Anthropic's claude-cookbooks repository. Acme is invented, and its figures are sample data. Section 3, Payout Calculation Rules, treats total loss thresholds, replacement cost versus actual cash value (ACV, replacement cost minus depreciation), supplements (hidden damage found after teardown), subrogation (recovering payments from the adverse carrier), salvage and towing, and diminished value.

Section 4 follows with a table of made-up exclusion and denial codes, EXCL-01 through EXCL-12. Each row gives a policy form reference and notes. EXCL-02, racing, cites PP-00-01 §A.12 and notes that track-day events are excluded even if "non-competitive." He can draw payout questions from Section 3 and denial questions from that table.